When a user asks about a website's Google rankings, backlinks or competitors, or about brand mentions in ChatGPT, Gemini and Perplexity, the question concerns that site's SEO (search engine optimization) or AI search presence. Requests about site audits, keywords and content briefs fall in the same group. The skill meant for these questions is `seo-pop`, which comes with the Seo Pop plugin listed in the Claude marketplace.